**How output finds its call several turns later**

Many messages can pass between the moment a slow tool starts and the moment it finishes, and the output still has to be tied to the right call. With async tools on the Claude Messages API, the link is the call's own ID. If Claude's `tool_use` block had the ID `toolu_04` and you first answered it with `status: "running"`, your next `user` message after the work ends carries another `tool_result` block whose `tool_use_id` is `toolu_04`. That block is called a late result, and a final one needs no `status` field.